**Organization settings > Git providers in Claude, under ZDR**

The Git providers page in Claude's Organization settings (claude.ai/admin-settings/source-control) is where an organization links GitHub. If the organization has zero data retention (ZDR) enabled for Claude Code, a link attempt on this page may produce an error stating that you need to be an owner of the GitHub organization. The message can appear even for someone who already is an owner, because the actual obstacle is ZDR.